**After I answer all the questions about which regulators we follow, can I get that in a form my team can read? We have a new hire starting.**

Yes, under one condition. The `/regulatory-legal:cold-start-interview` skill in Anthropic's claude-for-legal repository tells Claude that if you did not upload a watchlist or a prior gap analysis, it should offer at the end of the watchlist part of the interview to write a standalone watchlist memo that you can share and maintain. The memo holds the same content the interview just captured: your regulators, why you watch each one, and the feeds behind them. It is written in a format you can circulate or hand to a new hire.